**Anthropic's December 18, 2025 skills update**

Anthropic's skills update of December 18, 2025, announced in the post "Skills for organizations, partners, the ecosystem," had three parts. Admins gained organization-wide management of skills, a directory of partner-built skills opened, and an open standard was published so that skills work across AI platforms. A skill, in Anthropic's usage, is a way to teach Claude a repeatable workflow. Anthropic described the goal of the three changes as making skills easier to deploy, discover and build.